A solo developer building a recipe-planning assistant wants repeated request content to cost less, but he would prefer not to decide where the reusable part ends.

Automatic caching, a form of prompt caching in the Claude Messages API, fits. Prompt caching stores a request's prefix, the part up to a cache point, so that reading it again costs far less. With automatic caching, he puts one `cache_control` field at the top level of the request, and the API places the cache point for him. The manual alternative is marking the point himself, for example by adding `cache_control` to the last tool in his list.

Once caching is on, changing any tool definition loses the whole cache. On Claude Sonnet 5, a prefix under 1,024 tokens isn't cached and no error appears. Also, `input_tokens` leaves out the cached prefix.